A credit union's internal script handles employees who ask for more monthly Claude usage by writing a higher cap for them directly. The cap changes, yet the employee's request still shows as waiting.

That happens because setting a limit with `POST /v1/organizations/spend_limits` does not transition a pending request. The Spend Limits API for Claude Enterprise organizations has an approve endpoint that covers both jobs at once: `POST /v1/organizations/spend_limit_increase_requests/{id}/approve` writes a per-user spend limit for the requester at the `amount` you supply and moves the request to `approved`. It needs an Enterprise Admin API key with the `write:spend_limits` scope.

In the Python SDK, one call replaces the script's direct write:

```python
import anthropic

client = anthropic.Anthropic()

increase_request = client.beta.organization.spend_limits.increase_requests.approve(
    "slir_01AbCdEfGhIjKlMnOpQrSt", amount="75000"
)
print(increase_request.status)
```

The `amount` is in cents for USD, and `approved` is a terminal status.